When `purview_sensitivity_labels` is absent or `null` in a Compliance API response, Anthropic recorded no answer about the file's Microsoft Purview sensitivity labels. Causes include an organization that doesn't get labels, an upload from before labels were on, and some ways of adding a file. For project files, file metadata and chat messages always omit the field or set it to `null`. A file without the field can still have a label, and the Activity Feed might show it. The field is in beta for Claude Enterprise organizations.